Shallow answers to hard questions can be addressed without changing the Claude model. The same model can spend more tokens on a response for greater depth, or fewer for a faster and cheaper result. All thinking is billed as output tokens whether or not it is shown, so this trade affects the bill. The Claude Platform setting that governs it is effort, and lowering it is a better first step than turning thinking off.